If you asked for a fix in Claude Code and received a short explanatory note in place of a patch, the reviewing agent couldn't confirm everything that it must. A patch is delivered only when the reviewer vouches that it deals with the single finding it targets, adds no new vulnerability, and changes no other behavior. Doubt about any one of these points is enough to withhold it. This rule governs the independent patch review of the Claude Security plugin.